There is no result to build after a mouse click in a TypeScript driver for Claude's beta browser toolset. The method awaits the click on your own browser wrapper and resolves to `void`, and the text that `claude-opus-5-6` (the model in Anthropic's example) reads back is "Clicked." Although TypeScript code usually favors camelCase, this override is named `left_click`, as in Python.

```typescript
protected override async left_click(
  ctx: BetaToolsetCallContext,
  input: BetaBrowserLeftClickInput
): Promise<void> {
  await this.backend.click(input.target, input.tab_id);
}
```